**Q: Is there a setting to keep Claude from reading files outside the project folder during Code sessions in our third-party Claude Desktop deployment?**

Yes: `blockReadsOutsideWorkingDirectories`, a boolean key in Claude Desktop on 3P (third-party), available since version 1.46388.1. With it on, Claude's file tools refuse most reads outside the Code session's folder and any folders listed in `allowedWorkspaceFolders`, in every mode.

```json
{ "blockReadsOutsideWorkingDirectories": true }
```

It has limits you should plan around:

- Shell commands are only partly limited.
- Users can re-open folders, even home, in their Claude Code settings.
- Git configuration stays readable and can hold credentials.
- Claude Code managed settings usually win unless they set `parentSettingsBehavior: merge`.